# Worked example: a marketplace weighs the content policy enforcement cookbook

Suppose a marketplace has two moderation jobs and is looking at the content policy enforcement cookbook in Anthropic's claude-cookbooks repository. In that cookbook's pattern, Claude compiles a written policy into rules and extracts typed fields from content, and a plain-Python rule engine makes the decision.

**Job one: seller listings.** The marketplace wrote its own listing policy and revises it often. A policy team with no engineers maintains it, sellers appeal rejections and expect reasons, and live listings are re-checked after each revision. This matches the conditions under which the cookbook's README says the pattern fits: a policy that is your own and changes frequently, verdicts that must be explained to submitters or auditors, content re-checked across placements or policy versions, and policy owners who aren't engineers.

**Job two: flagging violent content.** This is standard single-category detection. The README says the pattern is the wrong tool for detection of that kind, citing CSAM and violence, and points to dedicated classifiers. The marketplace leaves this job out of the trial.

**The trial.** An engineer opens `guide.ipynb`, the cookbook's notebook, and runs it with default settings. By the README's estimate, that takes about 10 to 15 minutes and costs on the order of a dollar. The evaluation output is short, because the notebook's evaluation cell covers only 2 samples from each domain by default to hold the cost down. Wanting the complete results, the engineer sets `RUN_FULL_EVAL=1` and gets the full table.